Who actually runs the script? A developer building a freight billing assistant assumes that she needs her own server to execute whatever Claude writes and report the output back.

She doesn't. With the code execution tool on the Claude API, every command runs server-side in a sandboxed container, and the results return to Claude within the same request. Her app neither runs that code nor sends `tool_result` blocks for it.

One case needs handling. Her assistant also defines a client tool, meaning a tool that her own application executes, which looks up carrier rates. If Claude calls that tool alongside code execution, the API returns the code execution call without its result. The missing result isn't a failure. She runs the rate lookup, sends back the `tool_result` blocks for her client tools, and the code execution result arrives in a later response.